`workspaceId` is an option of the TypeScript `AnthropicGoogleCloud` client in `@anthropic-ai/google-cloud-sdk`, the SDK for Claude Models on Google Cloud (Anthropic managed). Its values look like `wrkspc_...`, and `ANTHROPIC_GOOGLE_CLOUD_WORKSPACE_ID` is the matching environment variable. It is required whenever the base URL is derived rather than given explicitly. The exception is the organization-level routes `/v1/organizations/*`, `/v1/compliance/*` and `/v1/user_profiles`, which need no workspace id.

```ts
const client = new AnthropicGoogleCloud({
  project: 'my-gcp-project',
  workspaceId: 'wrkspc_...', // or ANTHROPIC_GOOGLE_CLOUD_WORKSPACE_ID
});
```